# A first new plugin for claude-tag-plugins, from clone to merge

The GitHub repository anthropics/claude-tag-plugins contains plugins for @claude that connect the agent to common SaaS services, one plugin per service. A first-time contributor adding a service moves through these stages, as set out in CONTRIBUTING.md.

**Getting the code.** Setup takes two commands. No package manager is involved, and the only runtime dependencies are `curl` and `jq`, which the bundled scripts use.

```sh
git clone https://github.com/anthropics/claude-tag-plugins.git
cd claude-tag-plugins
```

**Branching.** The pull request process begins with forking the repo and creating a branch from `main`.

**Building the plugin.** Six steps follow in order:

1. Copy an existing plugin directory as a starting point.
2. Put the new service's name, description and version in the manifest, `.claude-plugin/plugin.json`.
3. Write `SKILL.md`, covering the connection guide, core operations, pagination and error handling.
4. Add reference docs under `references/` as needed.
5. Add executable scripts under `scripts/` if the skill is richer for them.
6. Add a row to the plugins table in the root `README.md`.

**Opening the pull request.** It targets `main` and carries a clear description of what changed and why.

**Signing.** Because this is the contributor's first pull request, the CLA bot comments on it with instructions for Anthropic's Contributor License Agreement (CLA). Only first-time contributors get this step.

**Merge.** The pull request cannot be merged until the agreement is signed.